**Where in claude.ai do we go to cut off an exposed MCP tunnel token, and which Claude Enterprise role can do it?**

Go to **Organization settings > Tunnels** at https://claude.ai/admin-settings/tunnels and open the tunnel's page. The person who opens it is an Owner, which here means someone with either the Owner or the Primary Owner role. That person should start immediately, since the page is where access gets cut off. The rest of the work is divided by a simple rule: steps that name the Owner, such as revoking the token, are theirs, and every step that doesn't name the Owner is done by the engineer who runs the tunnel stack.